**Q: Since Managed Agents is still in beta, I'd guess the `claude-api` skill supports fewer languages for it than for the Messages API. True?**

No, the two lists are identical. The `claude-api` skill, the open-source Agent Skill that gives Claude reference material for building on Anthropic's platform, covers eight languages on both the Messages API and Claude Managed Agents (beta): Python, TypeScript, C#, Go, Java, PHP, Ruby, and cURL. A C# or PHP developer therefore gets language-specific documentation for either surface, and so does someone sending requests with cURL.